Every refusal in a real-estate listing agent's log is tagged "dangerous command," including a run of harmless ones on the afternoon the company's credits ran out. The developer needs finer categories.

The `reason_code` field in Claude Managed Agents (beta, header `managed-agents-2026-04-01`) supplies them. Under the `auto` permission policy, where the server evaluates each call, the code appears in `evaluation.evaluated_permission` on tool-use events and should be read together with the outcome:

| Outcome | `reason_code` | Meaning |
| --- | --- | --- |
| `ask` | `indeterminate` | No determination, so the call paused for approval. |
| `deny` | `high_risk` | Evaluated as high-risk and denied. |
| `deny` | `indeterminate` | Denied without a determination, such as when the organization is out of credits or at a spend limit. |

Branch on these values and store them in audit records, but don't display them to end users. Handle unrecognized codes without failing.